**Q: We scored 24 on Anthropic's retail AI readiness matrix. How many pilots, and where?**

Start with 2-3 strategic pilots, in content generation or customer service. In the scoring guide of Anthropic's Enterprise AI Transformation Guide for Retail, a total of 16-31 points across the matrix's eight dimensions counts as Moderate Readiness, and 24 sits inside that range. The recommendation for this band has a second part: the retailer should modernize its data infrastructure while those pilots are under way. Comprehensive transformation with parallel pilots is what the guide recommends for the higher band of 32-48 points.